An e-learning company routes four kinds of work to Claude Sonnet 4.6: a student chat, a generator of coding exercises, a reviewer of difficult proofs and a rare curriculum-wide audit. Treating them identically makes chat slow and audits thin.

A single model can serve all four through the effort parameter, `output_config.effort` on the Claude Messages API, which trades thoroughness against tokens. The guidance for Claude Sonnet 4.6 covers four levels:

- `low` suits the chat. It is meant for high-volume or latency-sensitive chat and non-coding work.
- `medium`, the recommended level, suits the exercise generator. It best balances speed, cost and performance, and fits code generation, agentic coding and tool-heavy workflows.
- `high` suits the proofs, where complex reasoning and quality outweigh speed or cost.
- `max` suits the audit, offering the highest capability with no constraint on token spending.

Requests that omit the value run at `high`, so set it on each route.